**Q: Quickest way to check that my Safety Cases API access works? We may have zero cases.**

List your Safety Cases, which live at `/v1/compliance/review/cases`. On Claude Platform, put your Console Admin API key in `ANTHROPIC_ADMIN_KEY` and make the call, here with the Python SDK:

```python
import os
import anthropic

client = anthropic.Anthropic(api_key=os.environ["ANTHROPIC_ADMIN_KEY"])

cases = client.beta.compliance.review.cases.list(limit=100)
for case in cases:
    print(case.id, case.status.type)
```

A 200 response confirms that you can list Safety Cases, and an empty list counts as success. The same test applies on Claude Platform on AWS and on Claude Models on Google Cloud (Anthropic managed), using that platform's credentials and base URL. The Safety Cases API is in beta on all three platforms.